**A colleague says agents can't loop forever because a turn gets cut off eventually. Is that still true on self-hosted Claude Managed Agents 0.20.0?**

Not for every turn. Release 0.20.0 removed the stop at 500 model replies for turns that call sandbox tools or custom tools, so a turn like that can keep running with no limit. If your colleague is thinking of the 500-reply stop, it no longer protects those turns.

Give a session budget to every session that runs unattended. Watch the unit when you set the amount, because it's in cents: "500" means $5, not $500.